**The least-privileged user in a bash tool deployment**

The least-privileged user is the account with the fewest permissions that can still do the work, and it is the account under which a session for the Claude API bash tool (`bash_20250124`) should run. The bash tool is a client tool, so your application executes whatever command Claude requests. Treat each command as untrusted input. Pair the restricted account with an isolated environment, such as a container or a virtual machine, that holds the whole session.